Dev, a wedding photographer, heard that Claude Duet can pay through his Shopify wallet. He has scrolled the connectors directory twice and searched it by name, with no result, and wonders whether his account is missing something.

The directory is the wrong place to look. Shop Pay, Shopify's wallet, isn't listed in the connectors directory because it's built into Claude Duet, and that is where the connection is made.

Inside Claude Duet, Dev selects his avatar, selects the option to connect payments and chooses Shop Pay; on mobile he can select it from the recommended connectors list. He then signs in to his Shop Pay account and approves access. Claude Duet is a research preview for Pro and Max plans in the US, and Shop Pay isn't available in Claude, Cowork, or Claude Code for now.